With default settings, a cached model gateway token stops being used 90 seconds before it expires. A self-hosted Claude Managed Agents server on the `oauth_exchange` credential supplier then gets a new token for its next model call. The same margin decides which tokens the server accepts at all, since it refuses one whose validity is shorter than the margin. For that reason the margin has to stay below your tokens' lifetime. It is set by `inference.credentials.renew_before`, whose default is written `90s`.